The redirect URI, the address where `auth.claude.com` sends the browser after approval, depends on the kind of app in an on-device Sign in with Claude (beta) flow. A desktop or CLI app can use a local redirect URI; if the CLI runs over SSH, have the user forward that URI's port. A mobile app can use its own HTTPS redirect URI that opens the app. Should the mobile URI load in a browser instead, the server behind it needs to discard the code and redirect to an error page.